**Q: How strict is the path matching for repo skills? Any near-misses I should know about?**

Very strict. At session start, Claude Managed Agents (beta) discovers skills in a mounted GitHub repository at one pattern only: `.claude/skills/<skill-name>/SKILL.md`, starting from the repository root, with exactly one directory level under `skills`.

| Path | Discovered at session start? | Reason |
| --- | --- | --- |
| `.claude/skills/code-review/SKILL.md` | Yes | Matches the layout |
| `.claude/skills/SKILL.md` | No | No skill directory wraps the file |
| `.claude/skills/tools/code-review/SKILL.md` | No | More than one level deep |
| `skills/code-review/SKILL.md` | No | The `skills` directory is outside `.claude` |

Each miss is fixed the same way: give the skill its own folder directly inside the root `.claude/skills` directory.